**Annotated session: reading one `ant messages create` call line by line**

This session assumes that `ant`, the Claude API's command-line tool, is already installed and authenticated. The command calls the Messages API with the model `claude-opus-5-6`:

```bash
ant messages create \
  --model claude-opus-5-6 \
  --max-tokens 1024 \
  --message '{role: user, content: "Hello, Claude"}'
```

**Notes on the request.** Nobody typed a JSON request body here. With `curl`, the developer writes that JSON by hand, while `ant` assembles it from typed flags such as `--model`, `--max-tokens` and `--message`. YAML supplied on stdin is the other way to give `ant` a body. When a string field should hold the contents of a file, an `@path` reference inlines the file into that field.

```json
{
  "model": "claude-opus-5-6",
  "id": "msg_01YMmR5XodC5nTqMxLZMKaq6",
  "type": "message",
  "role": "assistant",
  "content": [
    {
      "type": "text",
      "text": "Hello! How are you doing today? Is there something I can help you with?"
    }
  ],
  "stop_reason": "end_turn",
  "usage": { "input_tokens": 27, "output_tokens": 20 /*, ... */ }
}
```

**Notes on the response.** The CLI prints the complete API object in JSON, so the reply text is one part of a larger structure. The `type` field is `"message"` and `role` is `"assistant"`. The `content` field is an array of blocks, which holds a single text block in this sample. The `stop_reason` is `"end_turn"` in this case, and `usage` reports 27 input tokens and 20 output tokens, with further usage fields abbreviated.

**Notes on the next step.** To pull out only certain fields, use the `--transform` query that is built into `ant`. It removes the need for a separate program such as `jq`. For list endpoints, the CLI handles pagination automatically.